**Which GitHub role covers which setup step?**

Installing the Claude GitHub App and linking it to a Claude organization takes an owner of the GitHub organization. Adding branch rules takes a repository admin, plus a paid GitHub plan when the repository is private. Adding a repository takes push access to it from whichever GitHub account is connected to Claude. Together these make up the GitHub-side requirements of PR Steward, the Claude feature that commits fixes to pull requests. A person who lacks some of this access can involve someone who has it.